**Moving a Claude thinking workload to another platform**

*We're leaving the direct Claude API for a cloud provider. Do we lose thinking or drop to a preview tier? Also, what's its zero data retention status?*

Thinking, the reasoning Claude does before it answers, has stable status on each of these platforms:

- Claude API
- Amazon Bedrock
- Amazon Bedrock (bedrock-runtime)
- Claude Platform on AWS
- Claude Models on Google Cloud (Anthropic managed)
- Claude Models on Google Cloud (Google managed)
- Microsoft Foundry

Moving among them keeps you on a stable feature. Thinking is eligible for zero data retention (ZDR), with one exception to check: restrictions apply to Covered Models.